**The example dev container as a team convention**

The example dev container, a Docker environment published in the claude-code repository, standardizes how a team runs Claude Code once you commit it to your repositories. It is a convention and not an enforcement boundary, because Claude Code does not require a container in order to run. If developers should be unable to run Claude Code outside the dev container, enforce that rule with your organization's device management or software allowlisting tools.